The daily build reports that Yusuf, a release engineer, pipes into Zoom chat sometimes arrive cut off or full of odd symbols. The Team Chat troubleshooting guide in the Zoom plugin for Claude, part of Anthropic's knowledge-work-plugins repository, attributes truncated or garbled Team Chat messages to special characters or to exceeding the 4096-character limit. Its remedy is to sanitize each message before sending. The pattern trims the message, removes control characters with the regex `/[\x00-\x1F\x7F]/g`, and cuts the result to the limit with `.substring(0, 4096)`:

```javascript
function sanitizeMessage(message) {
  return message
    .trim()
    .replace(/[\x00-\x1F\x7F]/g, '')  // Remove control chars
    .substring(0, 4096);                // Enforce limit
}
```

Yusuf passes each report through `sanitizeMessage`, keeping in mind that any text beyond 4096 characters is dropped.